**How to send a first Messages API request from Python or the `ant` CLI**

The Messages API is the part of the Claude API that takes a list of messages and returns Claude's reply. These steps use Claude Opus 5.6 (`claude-opus-5-6`), the recommended default for most work, including complex agentic coding. For the hardest long-running agentic and research tasks, the step up is Claude Fable 5.2 (`claude-fable-5-2`), priced at twice Claude Opus 5.6.

**1. Send the request.** With the Python SDK:

```python
import anthropic

message = anthropic.Anthropic().messages.create(
    model="claude-opus-5-6",
    max_tokens=1024,
    messages=[{"role": "user", "content": "Hello, Claude"}],
)
print(message)
```

The `ant` command-line tool makes the same call:

```bash
ant messages create \
  --model claude-opus-5-6 \
  --max-tokens 1024 \
  --message '{"role": "user", "content": "Hello, Claude"}'
```

Repeat `--message` to pass several turns, or supply the request as YAML in a heredoc that begins with `ant messages create <<'YAML'`. Both examples give `content` as a string, but a request may also give it as an array of blocks.

**2. Read the response.**

```json
{
  "id": "msg_01XFDUDYJgAACzvnptvVoYEL",
  "type": "message",
  "role": "assistant",
  "content": [{"type": "text", "text": "Hello!"}],
  "model": "claude-opus-5-6",
  "stop_reason": "end_turn",
  "stop_sequence": null,
  "usage": {"input_tokens": 12, "output_tokens": 6}
}
```

The reply arrives in `content` as an array of blocks, here a single `text` block. The `stop_reason` field records why the response ended: `end_turn` in this case, and `max_tokens` when the token limit cut it off. Token counts for each direction are in `usage`, under `input_tokens` and `output_tokens`.